A podcast-hosting company pages its security team on every nonzero exit from an hourly job, and a flaky network keeps waking people. The job runs `axt-verify`, Anthropic's open-source verifier for the Access Transparency transparency log (beta). Its exit status `3` means that the run could not complete and should be run again. With the `run` command, whatever was already verified is saved to the state file.

Status `3` has these causes:

- In `events FILE`, no published checkpoint (the log's signed statement) covered an event's index within the wait.
- Network errors, rate limiting, or server errors outlasted the retries.
- A response was unexpected.
- The state file or a `--save` file could not be written.

The scheduler can rerun on `3`, with two limits. Once a run has succeeded, escalate a `3` that persists. Also escalate when `events FILE` reports the same event uncovered on two runs at least a day apart.